The five `status` values of a Compliance API remote session (Claude Enterprise only) are `pending`, `active`, `paused`, `archived` and `failed`. Deleted sessions are never returned at all. A `pending` session is still being provisioned and has no transcript, so `GET /v1/compliance/apps/sessions/remote/{session_id}/messages` answers 404 for it until provisioning completes. Handlers should pass through any status they do not recognize.